Extraction of sensitive information, modification of critical data, and destructive actions are three outcomes that testing identified as possible when Claude is manipulated inside a spreadsheet and allowed to act without verification. The finding concerns prompt injection, hidden instructions that external files can carry, and it applies to Claude for Excel, the add-in that integrates Claude into Microsoft Excel.